**Delete request rejected with `400`: where to look**

An administrator at a Claude Enterprise organization sends a delete request with a Slack channel's `slch_` ID to the beta Claude Tag API and receives status `400` rather than a confirmation. The next step for this particular status is to compare the channel's situation against the channel removal rules. They're grouped with the setup and Enterprise Grid rules under the name Claude Tag channel and workspace rules.